**Giving a pull request classifier more abilities**

For a Claude Approvals classifier to look at files outside the diff, list `code`, which grants read-only access. To have it leave a single comment of at most 5,000 characters, list `comment`. If it should open review threads for what it finds, read parts of existing threads, and resolve or reopen its own (16 open at most), list `findings`. All three go under `tools` in the classifier's `def.yml`. Grant them knowing that they stay active on pull requests from forks and outside contributors, whose text can steer their use. The product is a public beta on Team and Enterprise plans.

```yaml
tools: [code, findings]
```